**Briefing: where the custom-connector skill's outputs go**

*Subject:* the custom-connector skill in Anthropic's Claude for Manufacturing plugin, which connects a plant's systems by working down a seven-tier access ladder.

*Outputs covered.* The skill yields either a working connection (Tiers 1–6) or, at Tier 7, a specification for a scheduled export. Its other outputs include the tier decision record, the field mapping document, the credential and scope record, test results from real customer data and a failure-mode note.

*Default rule.* Claude prints each document it produces in the reply, in full. The reasoning is that the person reads the reply, and a document found only on disk has been neither seen nor checked. An additional saved copy is fine in Word or Excel format, never `.txt`, but a file may not replace the reply.

*The exception.* The connection plan is saved and named rather than printed, and it appears in full only when no file can be written. It is stored at `connector-output/connection-plan.html` and holds the tier decision record: the chosen rung, the reason for it, what was ruled out, and what the customer gives up by not being one rung higher, with each rung listed beside the call that checked it. The reply opens with the recommendation, the status, three questions and a comparison of manual, export and API options, and it names the file.

*Handoffs and approvals.* Three further rules follow the plugin's `shared/replies.md`. A record passed to another skill is saved and summarised, never pasted as raw YAML. Memory blocks are written where the plant's memory lives. The name on an approval is asked for, never taken from the account.